A publishing house automates decisions on connector requests in its Claude Enterprise organization. A developer comparing the job's call log with the Activity Feed, the Compliance API's record of events, counts fewer activities than calls and wants to know what to expect.

Writes on connector requests and request blocks go through the Admin API's Connectors API with an Enterprise Admin API key. That API is in beta and isn't available with HIPAA readiness enabled. The feed records those writes in the key's organization and shows the key as an `api_actor`. Two kinds of call leave no activity: reads, and writes that change nothing. A gap between the counts is therefore normal when the job polls or sends writes with no effect.

The reconciliation should compare only writes that changed something. To read the feed, the checking key needs `read:compliance_activities` or `read:org_audit`.